A developer blocked by an ended organization sign-in may be able to keep working in Claude Code without renewing it, by switching to their own account. The computer's managed settings must permit that account. Administrators should note the effect: settings from the Enterprise Admin Console stop governing Claude Code on that computer after such a switch, and also after the developer signs out. The switch is made by running `claude auth login` in the terminal and choosing the developer's own account.